A marketing manager who doesn't write queries wants to know whether mobile visitors in one country struggle more on the signup page than desktop visitors do. She can describe the question but has no idea what the page or button is called in the analytics setup.

The Fullstory connector lets her state it in her own words. Claude discovers her pages, elements and events so the question maps to her product, and builds segments, metrics and funnels from her description. It can then compute on demand: counts, rates, trends, funnels, journeys, dashboards and friction breakdowns, split by device, browser, geography or user property. For her case, she asks Claude for a friction breakdown of the signup page by device and geography, and Claude finds the page and runs it.